`high` and `xhigh` (extra high) are the values of the effort parameter at which Claude Opus 4.8 makes substantially more use of its tools in agentic search and in coding. Effort is the Claude API control that exchanges capability for faster speed and lower cost. The effect matters because Claude Opus 4.8 otherwise tends to favor reasoning over tool calls.